# Worked example: a podcast layout in a Zoom meeting

A developer wants a Zoom meeting with three hosts to look like a podcast. The Immersive Experiences guide in the Zoom plugin for Claude (Anthropic's knowledge-work-plugins repository) has a matching pattern for the Zoom Layers API, which draws custom video layouts. Its podcast layout places 2-3 hosts over a custom background, with `drawParticipant` and `drawImage` as the key APIs.

**Preparing the background.** Following the guide's performance advice, the developer pre-renders the background to a single canvas image.

**Entering immersive mode.** Once the Zoom Apps SDK object `zoomSdk` is configured, the app starts immersive mode and fetches the attendees.

```javascript
await zoomSdk.runRenderingContext({ view: 'immersive' });

const { participants } = await zoomSdk.getMeetingParticipants();
// ... position participants with drawParticipant()
```

**Sharing the layout.** The meeting host sets the arrangement from a UI panel, and participants receive it via Socket.io or a backend. Each participant's app mirrors the host's: it calls `runRenderingContext()`, calls `drawParticipant()` for each participant at the positions the host uses, and calls `drawImage()` with the same background.

**Animating a change.** When the layout shifts from one arrangement to another, the developer uses `requestAnimationFrame` for a smooth transition and minimizes `drawImage` calls during the animation, as the guide advises.

**Final checks.** The developer confirms that every `zIndex` value stays within 0-10, the range the guide recommends. The layout is then tested on lower-end hardware, because the guide warns that not everyone has a fast machine.